**Worked example: taking control of Claude Duet's browser**

Suppose Claude Duet, Anthropic's agent, is making a booking in its cloud browser and the user wants to complete one form personally. Anthropic added the ability to take control of the browser after the October 2026 research preview launch.

*Before the takeover.* The agent receives the page's text, screenshots if used, and downloads, which it has to read to do the job. The site's code and cookies stay on the browser machine, away from Claude Duet's memory and the user's connected apps, and no command the agent has can read cookies out. Because page content does come back, Claude Duet has other checks as well, and uses the prompt-injection safeguards described in Anthropic's browser-use research.

*During the takeover.* The user fills in the form. Claude doesn't see the page and takes no screenshots.

*At handback.* Claude picks up where the user left off, using tools, screenshots among them, that show it where things are and what to click next. It can see what is on the page at that moment, including anything still in the form. If the user signed in, Claude can use that account.

*The risk.* The browser is designed to hide sensitive fields for passwords and card numbers from Claude, but websites are built differently and it may not recognize every one.

*What Anthropic advises.* The user should click "submit" or clear sensitive details before handing back control or stepping away. If the step is a password and Claude Duet's in-app sign-in form appears, Anthropic recommends that form as the best way to enter it, since it is designed to keep credentials concealed.